**When `env` values take effect in Claude Code**

The `env` key in a Claude Code settings file maps environment variable names to string values, for every session and for the subprocesses that Claude Code starts. The moment a value becomes active depends on the file that holds it.

User settings (`~/.claude/settings.json`) and managed settings (the ones an organization deploys) are applied at startup. If someone saves a change that alters the merged `env` while a local session is running, Claude Code applies them again. A file passed with the `--settings` flag is applied at startup.

Project settings (`.claude/settings.json`) and local settings (`.claude/settings.local.json`) wait longer: their values arrive after you trust the workspace. In `-p` mode the trust dialog is skipped, and the values apply at startup. As with user settings, a running local session reapplies them when a saved change alters the merged `env`.

One class of variables doesn't wait for trust. Variables that Claude Code classifies as safe, such as model selection, timeouts and limits, and feature toggles, apply at startup from every settings file. The exception is the set of variables that project and local settings aren't allowed to set at all.

Moving a session adds another moment. On v2.1.246 or later, after you move with `/cd`, Claude Code applies the new directory's project and local `env` values on top of the previous directory's.

| Source of the value | Applied |
| :- | :- |
| User, managed | Startup, and on a saved change in a running local session |
| `--settings` | Startup |
| Project, local | After trust (startup with `-p`), and on a saved change in a running local session |
| Safe variables | Startup |